An operations engineer runs an internal dashboard and wants Linear to call his server when something changes, so that he can stop polling. That mechanism is a webhook, and the `linear-api` skill reference in Anthropic's claude-tag-plugins repository lists the GraphQL operations that manage one. To create it, he sends this mutation:

```
webhookCreate(input: {url, teamId, allPublicTeams, resourceTypes, secret, enabled, label})
```

The `secret` is what his server later uses to verify the `Linear-Signature` header on each delivery. To see what is already registered, `webhooks(first)` lists webhooks and `webhook(id)` gets a single one. When the dashboard moves to a new address, `webhookUpdate(id, input)` changes the webhook, and `webhookDelete(id)` removes it once the dashboard is retired.